`ppc-ab-test-design` is one of the agent skills in the PPC & Paid Media Skills plugin that Automations.app lists in the Claude marketplace. The listing says it designs paid-media A/B tests, holdouts, and lift analyses. Those designs come with guardrails and with predeclared decisions, meaning decisions stated ahead of time.